Before a veterinary software company lets other clinics use its vaccination-reminder instructions and scripts for Claude, the lead developer wants a review routine better than rereading the files once.

The bundle is an Agent Skill: a directory with a `SKILL.md` instruction file plus optional scripts and reference files. Anthropic's pre-sharing checklist for Skills divides the review into three parts.

1. **Core quality** covers the description, length, structure and wording. Examples are a `SKILL.md` body under 500 lines and consistent terminology.
2. **Code and scripts** covers error handling, dependencies, paths and validation. Examples are required packages listed and verified, and forward slashes only.
3. **Testing** covers evaluations, models, real usage and team feedback. It asks for at least three evaluations and tests with Haiku, Sonnet and Opus.

The developer can assign one reviewer to each part, since proofreading the Markdown says nothing about whether the reminder scripts handle errors.